**Q: Can I prevent SSH sessions in Claude Desktop from starting on hosts where the Claude Code sandbox doesn't work?**

Yes, in part, through a beta key. Claude Desktop v6.28899.2 (2026-11-19) added `sshHostSandboxUnavailable` (beta) for third-party deployments. With the value `refuse`, it stops new SSH sessions on hosts where Claude Code's sandbox can't start.

Before you set it, note that `refuse` also stops new SSH sessions on all Windows hosts, not just some of them. The key also has gaps: it doesn't cover every case, and its help lists the cases it leaves out. Read that help before relying on the setting for your hosts.